Match days push a football fan app's comment feed to volumes that no volunteer team can read. The developer wants every comment screened automatically and worries that the bill will climb with the traffic.

Content moderation with Claude fits, and the first decision is the model. The size of the data matters when choosing one, so the developer should begin by counting posts and characters per month. If costs are a concern, a smaller model such as Claude Haiku 5.5 is an excellent choice because of its cost-effectiveness.

Anthropic's estimate for a social media platform shows the gap. Moderating 1 billion 100-character posts per month comes to $3,610 USD with Claude Haiku 5.5 and $180,500 USD with Claude Opus 5 or Claude Opus 4.8. Actual costs might differ from these estimates.